# Design note: displaying Claude API federation rules in an internal tool

Our tool shows `BetaFederationRule` objects, which the beta endpoint `POST /v1/organizations/federation_rules` returns. Each is a rule under which an external OIDC identity is exchanged for an Anthropic OAuth access token. Four parts of the object need deliberate handling.

**Status.** The tool labels a rule as archived whenever `archived_at` is non-null, because such a rule rejects token exchange.

**Actors.** `created_by_actor_id`, `updated_by_actor_id` and `archived_by_actor_id` record who created, last updated and archived the rule. The values are tagged IDs that begin with `user_` or `svac_`, and each field can be null.

**Workspaces.** The display reads three fields in this order:

1. If `applies_to_all_workspaces` is true, show "all workspaces". The rule then covers the whole organization, later-created workspaces included. `workspace_ids` may still hold entries, but exchange ignores them, so listing them would mislead.
2. Otherwise show `workspace_ids`, the preferred record of where the rule is enabled.
3. If that list is empty, show `workspace_id`. It is the legacy single-workspace binding, and older rules may carry nothing else.

To enable further workspaces on an existing rule, the tool uses the `/federation_rules/{federation_rule_id}/workspaces` sub-resource.

**Target.** `target` names the identity that minted tokens act as. Rule creation currently always takes a `service_account` target, shaped like this:

```json
{
  "service_account_id": "svac_01SDCCSbTxrXDpWc1phhtcfK",
  "type": "service_account"
}
```

The tool still inspects `type` on a returned target before touching other fields, and reads `service_account_id` only when `type` is `service_account`. In that case, tokens minted through the rule act as that service account.